A replacement bucket, registered under a new name and given its own key and roles, is the next step in two cases during Amazon S3 External Storage activation (Admin API, Enterprise Frontier Safeguards beta). In the first, you verified the setup file deployment, activated again, and the check still failed. In the second, no other organization has ever used the AWS account. Let your Anthropic account team know if the replacement fails the same way. The check in question is `already_registered`.